**Q: What do I actually say to Claude so the little app it made me can think, not just show lists?**

Ask Claude to "embed AI in the app" or to "have the app call Claude." Those phrases are for when you want the tool to reason rather than just display content. The app Claude builds in conversation is called an artifact, and artifacts can call Claude directly. You can also spell out what the reasoning should do. For example: "Have the app call Claude to look at my saved items and suggest one I haven't considered." The same approach works for writing custom text or responding to what you do in the app.